**A user message that gets no visible reply during background work**

An agent on the Claude Messages API forwards a user's message alongside ordinary tool results while a slow call is still running, and the reply often fails to arrive. This can happen with async tools, the feature for delivering slow results later, on a model such as `claude-opus-5-6`. Anthropic's recommended reply instruction rides on the answer to a `wait` call, and a response calling other tools may offer none. For a message that isn't urgent, hold it back until a response ends the turn or contains `wait` as its sole call.